**Q: We'd like analysts to use Claude for Financial Services in Cowork, while engineering runs the same agents behind our workflow engine. My understanding is that both setups share one prompt and one set of skills. Is that right?**

Yes. The README of `anthropics/financial-services` says everything in the repository is available "two ways from one source." The first way is to install it as a Claude Cowork plugin. The second is to deploy it through the Claude Managed Agents API, behind your firm's own workflow engine. Whichever route you take, the agent uses the same system prompt and the same skills. The decision you make is where it runs.